Rocket, the single-prompt website generator, routed tasks across three Claude models in the hybrid setup described in Anthropic's case study. Claude Opus 4.6 handled deep research and strategic decisions about site architecture and user flows. Claude Sonnet 4.5 powered code generation, producing clean, production-ready HTML, CSS and JavaScript. Claude Haiku 4.5 took speed- and cost-optimized tasks where lighter processing was sufficient.